**A channel that no longer accepts posts**

Elena administers her company's identity provider (IdP) and has finished an end-to-end test of an IdP, a Model Context Protocol (MCP) client and an authorization server. She opens `#enterprise-managed-auth-ig` on Discord to share the results and finds she cannot post.

That channel is archived as read-only. The Enterprise-Managed Authorization (EMA) Interest Group, which it hosted, has been folded into the MCP Authorization Interest Group and no longer operates as a standing separate group. EMA extension interoperability work across IdP, client and authorization server now has two homes. Elena can post her findings in the EMA interop thread inside `#auth-ig`. She can also present interoperability and deployment progress in a deployment-report slot on the Auth IG Call, requested by replying to the agenda thread in `#auth-ig`.